# Choosing a control for Web Fetch routed through an MCP server

In Claude Desktop on third-party (3P), an entry in `managedMcpServers` can carry `"replacesBuiltinTools": { "WebFetch": "fetch_page" }`, so that your own MCP tool serves the built-in Web Fetch tool. Pick the control that matches your goal.

| Goal | What to set |
| - | - |
| Have Web Fetch ask first | `"ask"` for your tool in the server entry's `toolPolicy` |
| Stop direct fetching but keep fetching through your server | `"WebFetch"` in `disabledBuiltinTools` |
| End web fetching | `"WebFetch"` in `disabledBuiltinTools`, plus either deleting the server's entry or setting your tool to `"blocked"` |

The second row surprises people. Listing `"WebFetch"` in `disabledBuiltinTools` leaves the tool available in sessions that go through your server. It removes Web Fetch in the places that would otherwise fetch on their own: app versions that ignore the key, Claude Code in the terminal when it follows your console settings, and users whose permission policy excludes the server. A permission policy that defines its own `disabledBuiltinTools` must repeat `"WebFetch"`.

For the third row, deleting just `replacesBuiltinTools` falls short, since Claude can go on calling your tool as an ordinary MCP tool.

Existing controls keep working alongside these: a `WebFetch` entry in `builtinToolPolicy`, each user's Web Fetch setting, and Claude Code's permission rules and hooks for `WebFetch`. Hooks registered under your tool's own name don't run.

Some states disable Web Fetch without your intending it. It is off when several entries claim `WebFetch` in `replacesBuiltinTools`, when the value is unreadable, and for a user who has the server's connector switched off. A disconnected server makes fetches fail. None of these cases leads to a direct request for the page.